**Code review: two identifier mistakes in a Python Agent SDK message handler**

This handler was submitted for a chat application that uses the Python Agent SDK. Imports are omitted, and `state` is the application's own dict.

```python
def handle(message, state):
    if isinstance(message, StreamEvent):
        agent = message.parent_tool_use_id or "main"
        state["panes"].setdefault(agent, []).append(message.event)
    elif isinstance(message, ConversationResetMessage):
        state["session_id"] = message.new_conversation_id
```

**Comment 1: the subagent panes never fill.** `StreamEvent` carries partial updates, received only with `include_partial_messages=True`, in four fields: `uuid`, `session_id`, `event` (the raw Claude API stream event as a `dict[str, Any]`) and `parent_tool_use_id`. The code routes on the fourth, which is `None` on every stream event. Only the main session produces them, so everything lands under `"main"`. Send stream events straight to the main pane, and attribute subagent output from complete messages such as `AssistantMessage`.

**Comment 2: the wrong value is stored as the session ID.** `ConversationResetMessage` arrives when the conversation is replaced while the connection stays open, as happens after `/clear`. Its `new_conversation_id` is an opaque identifier for the fresh conversation and isn't the new `session_id`. Switching to `message.session_id` would be wrong too, because that field names the session that was reset. The new `session_id` comes from the `ResultMessage` of the `/clear` turn:

```python
def on_clear_turn_result(result: ResultMessage, state):
    state["session_id"] = result.session_id
```

**Comment 3: set a minimum version.** The reset branch depends on Python Agent SDK 0.2.137 or later, so the project's dependency requirement should say so.